`ant messages create` is the `ant` CLI subcommand that calls the Claude Messages API. Once the CLI is installed and authenticated, this command sends one user message to `claude-opus-5-6`:

```bash
ant messages create \
  --model claude-opus-5-6 \
  --max-tokens 1024 \
  --message '{role: user, content: "Hello, Claude"}'
```

What it prints is the full API object, with the fields `model`, `id`, `type`, `role`, `content`, `stop_reason` and `usage`.